**Q: I assumed that pointing Claude Desktop at our own cloud provider means it never contacts Anthropic. Is that right?**

Not by default. Claude Desktop on third-party (3P) makes several connections to Anthropic out of the box:

- It sends a small amount of operational telemetry, namely crash reports and product analytics, which Anthropic uses to diagnose issues and improve the product.
- It checks for updates.
- It fetches the published model catalog.
- In Code sessions, Claude Code checks each fetched domain with Anthropic.

Managed configuration can turn each of these off, apart from `apt` updates on Linux (handled on the device) and the model catalog when you use the Enterprise Admin Console.